How does an overridden `execute` say no to a particular call? A call that reaches it has already been through the URL policy, the file policy, and `confirm`, yet the driver's own logic may still reject it. For the beta browser toolset in Anthropic's SDKs, the refusal is signaled with an error: throw `ToolError` in TypeScript, or raise `ToolError` in Python.

```typescript
protected override async execute(
  ctx: BetaToolsetCallContext,
  name: BetaBrowserMemberName,
  input: BetaBrowserMemberInput
) {
  // throw ToolError here to refuse
  return await super.execute(ctx, name, input);
}
```